A nursing instructor, Samuel, has dozens of comments in mind for a student's PDF essay, and he worries that seeing them all at once would be too much to check.

The tips in the `/pdf-viewer:annotate` command address the pacing. This command belongs to the PDF Viewer plugin in Anthropic's anthropics/knowledge-work-plugins repository, and it gives Claude three instructions about batches. Related annotations are to be batched in one call to the `interact` tool. Each batch is to end with `get_screenshot`, so the user sees the result. Proposals are to stay small, at 3–5 annotations per batch, so that review is easy. In the default workflow, Samuel would therefore approve three to five annotations, look at the screenshot of the page, request any edits and then go on to the next batch.